**Two ways to clear the low-balance warning**

New credits from Anthropic are one way to remove the low-balance warning from the Claude for government organization admin portal. The alternative takes two steps: move every person to Anthropic-managed seat tiers, and delete the self-managed tiers, whose usage draws on the billing account's balance. That works because organizations left with nothing but Anthropic-managed tiers are not alerted. Until one of these happens, the spend-alert banner remains.